Coaches using a marathon training-plan generator asked to read why a rest week was placed where it was. The developer turned on reasoning for Claude Opus 5.6 in a streaming Messages API request, yet the reasoning text that came back was blank.

Two separate settings live in the `thinking` parameter:

```json
{"type": "adaptive", "display": "summarized"}
```

`"type": "adaptive"` selects adaptive thinking, where Claude determines whether to think. `"display": "summarized"` asks for a summary of Claude's reasoning. Many models omit that summary by default: `"omitted"`, which carries no text, is the default display on Claude 4.7 and later models and Claude Mythos Preview. Setting only the type explains the blank output.

With both keys set, the summary streams in `thinking_delta` events when Claude thinks. On Claude Opus 5.6 and Claude Sonnet 5.6 it arrives after the reasoning ends, following a pause.